**Matching names in Zoom's specification to the right call**

A contract developer, Wen, is searching Zoom's OpenAPI file and wants the exact labels for the calls that read customer data and for the ones that load it in large batches.

Those labels are operation IDs, the names that the OpenAPI document gives its operations. In the Zoom Revenue Accelerator API, reads of CRM data begin with `getCrm` and bulk imports begin with `bulkImport`:

| Object | GET (read) | POST (bulk import) |
|---|---|---|
| Accounts | `getCrmAccounts` | `bulkImportAccounts` |
| Contacts | `getCrmContacts` | `bulkImportContacts` |
| Deals | `getCrmDeals` | `bulkImportDeals` |
| Leads | `getCrmLeads` | `bulkImportLeads` |

The import names leave out "Crm", so a search for that string misses them. Each pair shares a path, such as `/zra/crm/leads`. The Zoom plugin in `anthropics/knowledge-work-plugins` lists all eight in its Revenue Accelerator reference.